**I set `algn="ctr"` on the label in my PowerPoint shape. Is that all I need to center it both ways?**

That handles only the horizontal direction. The PowerPoint XML Reference in the pitch-deck skill (Pitch Agent plugin, anthropics/financial-services) centers a label inside a shape with two separate settings:

```xml
<p:txBody>
  <a:bodyPr rtlCol="0" anchor="ctr"/>
  <a:lstStyle/>
  <a:p>
    <a:pPr algn="ctr"/>
    <!-- text run -->
  </a:p>
</p:txBody>
```

Vertical centering comes from `anchor="ctr"` on `<a:bodyPr>`, the body properties of the shape's text. Horizontal centering comes from `algn="ctr"` on the paragraph's `<a:pPr>`. The skill's filled-rectangle example uses both together for its label.